**Reproducing a rare mismatch on demand**

Schema mismatches are rare in Claude API structured outputs, so testing a handler needs a deliberate trigger. Pair a short prompt with this raw JSON schema, which demands endlessly nested objects:

```json
{"type": "object", "properties": {"next": {"$ref": "#"}}, "required": ["next"], "additionalProperties": false}
```

Although the API accepts it, recursion is an unsupported schema feature, and this schema is meant solely for the test. Choose a model that returns the stop reason in question, which is available on models later than Claude 5.5: `schema_enforcement_failed`.